During a lunch talk, a front-end engineer is asked how a machine picks a sensible next word in a line of JavaScript. Lydia Hallie's July 7, 2026 article on Claude Code offers a usable explanation. A language model predicts the next token, a piece of text from its vocabulary, by computing a probability for every token in that vocabulary and picking from the top. Take this input:

```
const x = await
```

A well-trained model puts high probability on `fetch` and near-zero on `banana`. The probabilities come from the weights, also called parameters, which are billions of numbers organized into large matrices. To predict one token, the model runs the input through those matrices in a long chain of matrix multiplications and reads the probabilities at the end.